**`hooks/hooks.json`, `.mcp.json` and `bin/` in a Claude Code plugin**

These three locations in a Claude Code plugin's directory are the ones to read before installing it:

- `hooks/hooks.json` holds the command each hook runs.
- `.mcp.json` holds each MCP server's command or URL.
- `bin/` holds executables that Claude's Bash commands can run, so read every file in it.

To reach them, run `/plugin`, select the plugin, and choose **Open homepage** or **View on GitHub** below the install options. When the pane offers neither link, open the marketplace's repository and find the plugin's directory there.